Calling a service's API directly from a Claude application leaves the developer responsible for writing the tool definitions, meaning a schema and a function for each tool. That implementation work is saved when the schemas and functions arrive already defined by a server that wraps the service. A server that supplies them in this way is an MCP Server, part of the Model Context Protocol (MCP).